`web_fetch_requests` reports how many web fetches took place for a Claude Messages API response. It is nested under `server_tool_use` within `usage`, giving the full path `usage.server_tool_use.web_fetch_requests`. The same `usage` object also holds `input_tokens`, `output_tokens`, `cache_read_input_tokens` and `cache_creation_input_tokens`. The following object records one fetch by the web fetch tool:

```json
{
  "usage": {
    "input_tokens": 25039,
    "output_tokens": 931,
    "cache_read_input_tokens": 0,
    "cache_creation_input_tokens": 0,
    "server_tool_use": {
      "web_fetch_requests": 1
    }
  }
}
```